**`x-zm-signature` and `x-zm-request-timestamp`**

These are two request headers on Zoom webhook deliveries, one for the signature and one for the request timestamp:

```
x-zm-signature
x-zm-request-timestamp
```

The webhooks troubleshooting guide in the Zoom plugin for Claude, found in the anthropics/knowledge-work-plugins repository, tells handlers to validate both of them. It also says to reject stale timestamps, which provides replay protection, meaning an old request sent again is refused. The advice is part of the guide's fix for signature verification failures.